Runway Agent saw weekly tasks rise about 23% in the four weeks after Claude Sonnet 5.5 became its default reasoning layer. The increase came with the same number of people, and costs fell over that period. Anthropic's case study on Runway reports a second measure as well: since July, the share of Agent video sessions that become a finished, multi-shot piece has gone up by about 20%.